**Loop code that expected a message**

Code written to read a message on every iteration over the SDK tool runner needs adjusting once streaming is on, because each pass then delivers a stream instead. Developers meet this when enabling early start for Claude's browser or computer toolset (beta, Python and TypeScript SDKs), which needs streaming. The argument responsible is `stream=True` in Python and `stream: true` in TypeScript.